`409` and `404` responses to a Claude Plugins API upload request (Create a plugin or Create a version) almost never mean that the files were stored. For a `409` with `plugin_name_taken`, first check whether your own earlier attempt created the plugin. Other `409` cases follow the failure handling of the endpoint called. For a `404`, verify the IDs sent and the other causes of that status. If none fits, treat the response as a `5xx` and find out whether the upload was stored.